Priya leads a backend team whose company runs everything on Google Cloud. She has been asked to add Claude to an internal product, and so far her team's learning plan is a shared folder of scattered links with no order to them.

The Claude Academy course "Claude with Google Cloud's Vertex AI" gives her a single path, because it teaches how to use Claude through Google Cloud's Vertex AI. Its modules run in this order:

1. Accessing Claude with the API
2. Prompt evaluation
3. Prompt engineering techniques
4. Tool use with Claude
5. Retrieval Augmented Generation
6. Features of Claude
7. Model Context Protocol
8. Agents and workflows
9. Final assessment

Priya can replace the folder with that sequence, starting her developers on API access and finishing with agents and workflows before the final assessment.